`BetaManagedAgentsAdvisor` is a platform advisor roster entry in the beta Sessions API for Claude Managed Agents. It represents a model that the session's primary thread may consult mid-turn. The object has two fields: `type`, which is `"advisor"`, and `model`, a string holding the advisor model id.

```
type: "advisor"
model: string
```